Clover Security uses the Claude Compliance API to give security teams organization-wide visibility into Claude Code usage. It shows who is building with Claude Code, how much is already protected by Clover, and where the gaps are. It then extends Clover's security controls to every developer. For Claude Enterprise, the Compliance API includes session content from Claude Code via the CLI and Claude Desktop.